**Q: I've run a lot of agentic evals and I suspect wall-clock time is a poor speed measure for comparing models. Am I right, and what should I log instead?**

You are, by the reasoning of the eval-audit-and-sweep guide from the "Picking the Right Model" workshop. Raw wall-clock time also captures retry backoff, user-simulator turns and tool execution, so it is sensitive to how much parallelism the run happened to be under. The guide prefers `agent_generation_seconds`, the sum of the agent's per-turn model generation time. For every pairing of a cell (one model-and-settings combination) and an example, it captures at minimum that figure, the boolean `passed` from the judge, and `input_tokens` and `output_tokens`, summed across all turns if the eval is agentic.